**Keeping thinking low when moving a Sonnet 5.5 request to Opus 5.6**

*We turned off up-front thinking on Claude Sonnet 5.5 with `between_tools`, and we'd like similarly little thinking on Claude Opus 5.6. What should the Messages API JSON look like?*

Drop `between_tools`, which Claude Opus 5.6 rejects with a 400 error, and choose a lower effort level, the setting that controls how much the model thinks. Raise `max_tokens` as well so that thinking has room.

The Claude Sonnet 5.5 body:

```json
{
  "model": "claude-sonnet-5-5",
  "max_tokens": 4096,
  "thinking": { "type": "between_tools" },
  "messages": [{ "role": "user", "content": "..." }]
}
```

The Claude Opus 5.6 version, with no `thinking` field:

```json
{
  "model": "claude-opus-5-6",
  "max_tokens": 16000,
  "output_config": { "effort": "low" },
  "messages": [{ "role": "user", "content": "..." }]
}
```